At a university core facility, Priyanka processes samples for many research groups. Each job follows the same path: send the data up, run the analysis, watch its progress, collect the output and check that the quality is acceptable. Before trying a chat-based tool, she wants to know which of those steps it handles.

The marketplace listing for the 10x Genomics Cloud extension for Claude names five things that users can do with it:

- execute Cell Ranger analysis
- upload data
- track pipeline progress
- retrieve results
- perform quality control checks

Each step in Priyanka's routine appears on that list. The extension enables Claude to interact with the 10x Genomics Cloud platform, so she can work on single-cell analysis pipelines directly through conversation. For one job, she could ask Claude to upload the data, execute Cell Ranger analysis, report on progress, retrieve the results and perform quality control checks.